# BM25: how a lexical search algorithm ranks documents

Lexical search finds text by matching exact terms. In retrieval-augmented generation (RAG) systems, one popular lexical algorithm is BM25, whose name stands for Best Match 25. The Claude Academy course "Building with the Claude API" pairs it with semantic search so that exact term matches are caught when semantic search would overlook them.

BM25 handles a query in four steps.

**Tokenizing.** The user's question is broken into individual terms. The query "a INC-2023-Q4-011" yields the list `["a", "INC-2023-Q4-011"]`.

**Counting term frequency.** For each term, BM25 checks how often it occurs across all of the documents. An everyday word such as "a" might turn up 5 times, whereas the incident ID "INC-2023-Q4-011" might turn up only once.

**Weighting by importance.** The counts become importance scores, and the relationship is inverse: the less frequently a term appears, the higher its score. Being common, "a" receives low importance. Being rare, the incident ID receives high importance.

**Finding the best matches.** BM25 returns the documents that hold more instances of the higher-weighted terms.

Each step feeds the next. Tokenizing produces the terms to count, the counts determine the weights, and the weights decide which documents come back. For the sample query, the outcome depends mostly on where "INC-2023-Q4-011" occurs, because that term carries the high weight and "a" carries a low one.